Duration, identity and workspace are the decisions to have ready before making a Developer API key for the Claude API, along with a name for the key. In the Claude Console, the duration goes in **Expires**, and it can't be changed once the key exists. The identity that the key acts as goes in **Linked account**. The workspace where the key functions goes in **Scope**. All three fields belong to the **Create key** dialog.